Gustavo, a QA analyst, has Claude click through his company's staging site in the browser. At the end of a testing afternoon he used to sweep through his window closing the pages Claude had opened along the way.

The feature involved is Claude in Chrome, and its tab handling changed in Claude Code 2.1.221 (August 4, 2026). That release changed Claude in Chrome to close the browser tabs it opens once it no longer needs them.

The change concerns tabs that Claude in Chrome opened itself. For Gustavo, this means a tab disappearing after Claude has finished with it is expected behavior and not a crash. If leftover tabs are still piling up, he can run `claude --version` to see whether his Claude Code is older than 2.1.221.